Ben shows his team a small meter of how much of their rate limit is used, and he would like it to move in finer steps so that slow growth is visible.

Version 0.3.335 of the Claude Agent SDK for TypeScript added `utilization_precise` to the `get_usage` response. The field appears on the response's rate-limit windows and on its `model_scoped` rows. It gives the same percentage as before, to one decimal place, so Ben's meter can display a figure such as 41.7 percent.

The field is present only when the server sends it. Ben's code therefore checks whether `utilization_precise` exists on each window or row, and falls back to the percentage that it already displays when the field is missing.